A disputes specialist faced a stack of chargeback requests from customers, some with supporting papers in other languages and several checks to complete. She wondered whether any bank had given this work to AI. The digital bank N26 uses Claude for these chargeback requests, according to Anthropic's customer story. Claude handles the entire process of translating the documentation, analyzing the claims and recommending decisions on complex cases with multiple verification requirements. Its output on the decision is described as a recommendation. Carolina Tavares, Lead Product Manager at N26, said of this work: "Claude was able to identify some details that the human eye missed."